Nadia is finalizing firewall rules for a web agency. The front-end developers want Claude to work with their browser, and she would rather not add a wildcard entry for a feature that the back-end group doesn't use.

The browser work is the Claude in Chrome extension. Its WebSocket bridge needs `bridge.claudeusercontent.com`, so that host goes on the allowlist.

The wildcard is `*.frame.claudeusercontent.com`, used for artifact content reads: when Claude opens an artifact, the Claude Code CLI fetches its files from this host. It is needed only when the Artifact tool is available for the account. For the back-end group, Nadia can turn the tool off and drop the requirement, either with the setting `"enableArtifact": false` or with an environment variable:

```bash
export CLAUDE_CODE_DISABLE_ARTIFACT=1
```